The tear-sheet skill in the partner-built S&P Global plugin, hosted in Anthropic's anthropics/financial-services repository, marks one instruction as a critical rule: "The files — not your memory of earlier conversation — are the single source of truth for every number in the document." The files in question are the intermediate ones under `/tmp/tear-sheet/` that hold retrieved and calculated data. When Claude generates the DOCX in Step 4, it reads values from them and does not rely on conversation context for financial data.